A logistics company runs its route-planning assistant on Claude Platform, and its infrastructure engineer wants a script that puts a workspace under an encryption key the company controls. The feature for this is a customer-managed encryption key (CMEK), and the Admin API sets one up with three calls in a fixed order.

First, create the external key, which registers the company's cloud key and returns an ID. Second, validate that external key. Third, attach it to a workspace. In the Python SDK, those calls are `client.organization.external_keys.create`, `client.organization.external_keys.validate`, and `client.organization.workspaces.update`.

This sequence is for Claude Platform. If the company were on Claude Enterprise, Claude Platform on AWS, or Claude Models on Google Cloud (Anthropic managed), the engineer would follow the CMEK setup steps for that offering instead.